**Q: When a research turn fails in the Chat SDK × Claude Managed Agents quickstart, should I just send my message again?**

It depends on which message you see.

"I lost my connection mid-research, but the work continues on the server" means the Anthropic event stream dropped mid-turn. Don't resend, because that would queue a duplicate research run. Wait for the turn to finish, then reopen the chat from the sidebar.

`Research run stopped early (retries_exhausted)` calls for the opposite response. The model or the sandbox hit repeated errors, commonly model overload, and the `session.error` lines in the server log say which. That failure is transient, so sending the message again is the right move.